# Architecture review minutes: four requested federation rules

The review group considered four requests for Workload Identity Federation rules on Claude Platform. A rule grants an `oauth_scope` to tokens that act as a target service account, whose `organization_role` is `developer` or `admin`.

**Request 1: ticket classifier.** The team asked for `workspace:developer`. The classifier only calls Claude and manages no Files, Skills, or other resources. *Decision:* `workspace:inference`, which covers Messages (including streaming and token counting), Models, and the OpenAI-compatible chat endpoint in the rule's workspace.

**Request 2: member invitation job.** The team proposed keeping its `workspace:developer` rule and targeting an `admin` service account to reach the Admin API. The group noted that the scope caps the token below the role, leaving Claude API access in that workspace only. *Decision:* an `org:admin` rule on an `admin` account, which gives full Admin API access apart from a few requests.

**Request 3: have the invitation job maintain every rule and issuer.** Although `org:admin` covers organization members, invites, workspaces, and API keys, such a token can create or modify only `workspace:developer` and `workspace:inference` rules. It also cannot update an issuer that backs a rule with any other scope. *Decision:* approved for those two scopes only.

**Request 4: reader for flagged messages.** The tool calls the Safety Cases API endpoint that reads a flagged message from any workspace in the organization, which requires `flagged_messages:read`. *Decision:* an organization admin creates the rule in the Claude Console against an `admin` service account. Later edits and changes to the issuer's signing keys are also restricted to an organization admin.